# Design note: recording outcomes in a spend approval tool

An internal tool lets team leads approve members' requests for higher spend limits. It calls the Claude API's beta endpoint `POST /v1/organizations/spend_limit_increase_requests/{spend_limit_increase_request_id}/approve` and shows a history of results.

**Success records.** For each HTTP 200, the tool stores `resolution.type`. Requests approved through this endpoint carry `{"type": "decision"}`, the variant for anything resolved other than by automatic approval. The value cannot prove that the tool did the approving, because an admin's action in claude.ai or an action by Anthropic falls under `decision` too.

**People.** The requester appears as `actor` and the approver as `resolved_by`. A user in either field has this shape:

```json
{
  "deleted": true,
  "email_address": "email_address",
  "name": "name",
  "type": "user_actor",
  "user_id": "user_01WxYzAbCdEfGhJkMnPqRsTu"
}
```

The history is keyed on `user_id`, since `name` and `email_address` are null when the account is unavailable or deleted. The `deleted` flag is true only for deleted accounts. The tool checks `type` before reading user fields from `resolved_by`, which may instead be a scoped Admin API key.

**Failure records.** Error handling has two branches:

1. The tool reads `error.details.error_code` from the response body, which is where endpoint-specific codes appear. This endpoint defines one, `sandbox_egress_restricted`, and pairs it with HTTP 403.
2. All other failures go to a shared handler. The general HTTP errors can come back from any Claude API method, so the approve call needs that fallback as much as any other call does.

Both branches store the HTTP status, and the first also stores the code.